`capabilities.compaction` is the field in a Models API response that shows whether a Claude model supports on-demand compaction, the beta feature that summarizes a conversation when a request carries the `compaction` parameter. To read the field, call the Models API with the `compact-2026-09-04` beta header and look at the entry for the model in question. In the C# and Go SDKs the field is written `Capabilities.Compaction`. A compaction request requires a model that supports the feature.